**Three ways to take part at Code w/ Claude 2026 Tokyo, compared**

Code w/ Claude 2026 Tokyo offered scheduled sessions, demos and office hours, and the three differed in timing and in how people got in.

Scheduled sessions had fixed slots on the agenda. They were split between a Founder stage and a Builder stage, and the agenda also held one workshop. Subjects ranged widely. Founder stage talks included one on building AI-native across industries with NTT, Mizuho and Mercari. On the Builder stage, the session "Code for loved ones" described something personal in scale: a single developer working alone used Claude to build an app so that he and his girlfriend could communicate despite a language barrier while learning one another's languages. That talk was given by Siyuan Yan (Matt) of Kyushu University.

Demos had no set slot. They were open for the whole day, and the intended way to see one was to stop by between sessions, without arranging anything beforehand.

Office hours also ran all day, but they worked the opposite way from demos on access: a place had to be reserved by signing up in advance. They were held in English.

In short, a person at the Tokyo event followed the clock for talks and the workshop, walked up for demos whenever a break allowed, and planned ahead only for office hours. Keynotes, demos and conversations with the teams behind Claude were recorded at the event for replay.